**Nightly job to sync organization members and workspaces on Claude Platform. Will `workspace:developer` cover it if we authenticate through federation?**

No. `workspace:developer` is limited to non-administrative endpoints, and organization members, invites, workspaces, and API keys belong to the Admin API. With Workload Identity Federation, two settings have to line up:

1. The federation rule's `oauth_scope` is `org:admin`.
2. The service account that the rule targets has `organization_role=admin`.

That pairing gives full Admin API access apart from a few requests. Federation management is one area with limits: an `org:admin` access token can create or modify only rules scoped to `workspace:developer` or `workspace:inference`, and it cannot update an issuer that backs a rule with any other scope.